**What will I be able to do after AI Fluency for Scientists?**

The Claude Academy course AI Fluency for Scientists (beta) names three abilities that you should have by the end:

- You can get help analyzing sensitive data without sharing the data itself.
- You can ask for answers that you are able to check, with the code, assumptions and sources shown.
- You can hand off a whole workflow and test whether you can trust the result.

The second and third abilities both involve verification. One concerns how you ask, so that an answer shows what it rests on. The other concerns testing the output of work that you have delegated.